Claude Managed Agents for Amazon Bedrock, the AWS-operated service for building autonomous agents with Claude, includes encryption at rest, IAM (Identity and Access Management) policies and CloudTrail. Anthropic's public preview announcement states that security and compliance teams can govern these agents through their usual Bedrock reviews and policies.